**Q: Our collector shows OS login names on Claude Desktop telemetry. Which toggle controls that field?**

The field is `process.owner`, and it holds the OS login name. Claude Desktop on 3P (the third-party deployment of the app) always sends `process.owner` to your OpenTelemetry collector, so expect the attribute to be present. What you can change is its value.

Add a `process.owner` entry to the `otlpResourceAttributes` managed-configuration key, and your value replaces the login name. That key, labeled "Resource attributes" and available since version 1.5354.0, is a name → value object whose attributes are attached to every span, metric and log.